**Handover memo: the Go helpdesk relay for Claude Managed Agents**

You are inheriting a small relay that forwards a teammate's request to a Managed Agents session (beta, Anthropic Go SDK) and stays connected until the turn ends. Three parts deserve a read before you change anything.

**Forwarding the request.** The teammate's words are not passed as a bare string. `anthropic.BetaManagedAgentsUserMessageEventParams` has a `Content` slice, each element is a content union, and the union's `OfText` field takes a pointer to a text block:

```go
msg := &anthropic.BetaManagedAgentsUserMessageEventParams{
    Content: []anthropic.BetaManagedAgentsUserMessageEventParamsContentUnion{{
        OfText: &anthropic.BetaManagedAgentsTextBlockParam{Text: "Summarize the repo README"},
    }},
}
```

The relay puts `msg` in `OfUserMessage` and sends it after the event stream is open.

**Deciding on paused tool calls.** When a tool call waits for a decision, the loop calls `approve`. That function is ours, so don't look for it in the SDK. It receives the stream's union value and returns a boolean. Ours asks whoever is on shift, though a fixed application rule would be equally valid. With nobody on shift, it denies.

```go
func approve(e anthropic.BetaManagedAgentsStreamSessionEventsUnion) bool {
    if !operatorOnShift() { // our helper
        return false
    }
    return askOperator(e) // our helper
}
```

**Not hanging up early.** It is tempting to treat every `anthropic.BetaManagedAgentsSessionStatusIdleEvent` as the end of the turn. Check `event.StopReason.Type` first. The value `"requires_action"` says that the session is waiting for the client, which is us, so the relay remains on the stream and goes on reading. If you simplify that case to an unconditional exit, the relay will leave turns that are still in progress.